A historian who studies parish records wants to fix his coding method in advance and lock it against silent edits. He assumes such tools are meant for machine learning labs, and he would rather not install a stack of extra packages or depend on an internet connection.

The Claude marketplace listing for the MethodSeal plugin speaks to each concern. MethodSeal lets a user pre-register a methodology and hash-seal it, and the listing describes its scope as "Any model, any field." By that description, historical research is covered as much as laboratory work, and the plugin is not tied to a single model. The listing also says "Pure Python standard library, no network," meaning that the plugin is built only from Python's standard library and makes no use of the network. These are the listing's own claims about the plugin.